A sourcing manager awarded coating work at two quantity tiers, but the customer now asks for a quantity neither tier covers. It is tempting to pick a price somewhere between them.

The quote-build skill in Anthropic's Claude for Manufacturing plugin does not allow that on sourced outside-processing lines, meaning lines priced from a buyer's recorded award after a `supplier-quote-request` sourcing event. A quantity that no awarded break covers is named, never interpolated. Two further conditions are flagged on the line: an MOQ (minimum order quantity) above the quote quantity, and a validity period that has expired. If a bid exists but has no selection record showing the buyer's decision, the skill cites it as *a supplier quote, not awarded* rather than treating it as sourced.